# Three response headers and what the Anthropic TypeScript SDK does with them

HTTP responses from the Claude API can carry headers that the Anthropic TypeScript SDK (`@anthropic-ai/sdk`) acts on or exposes. Three of them matter for identifying and retrying requests.

## `request-id`

The SDK copies this header into `_request_id` on the object that most methods return, including `client.messages.create()`. A typical value is `req_018EeWyXxfu5pfWkrYcMdjWG`. Supply it when reporting a request to Anthropic. The property exists on the top-level object only, and it is absent from nested objects and from messages built from a stream.

## `x-should-retry`

Ordinarily the status code decides whether a failed response is retried. When `x-should-retry` is present, with the value `true` or `false`, the SDK obeys the header instead of the status. A 5xx response marked `false` is therefore not retried.

## `retry-after`

This header sets the pause before the next attempt, and the SDK waits as long as it says. Otherwise, the pause comes from a short exponential backoff, meaning waits that grow from one attempt to the next.

## Reading headers yourself

The number of retries is controlled by `maxRetries`, whose default is 2. A single request overrides it through the second argument, as in `client.messages.create(params, { maxRetries: 5 })`. An application with its own scheduler can disable retries on the client and inspect the error:

```typescript
const client = new Anthropic({ maxRetries: 0 });

try {
  await client.messages.create({
    max_tokens: 1024,
    messages: [{ role: "user", content: "Hello, Claude" }],
    model: "claude-opus-5-6"
  });
} catch (err) {
  if (!(err instanceof Anthropic.APIError)) throw err;
  console.log(err.status, err.headers?.get("retry-after"));
}
```

A 4xx or 5xx response and a failure to connect both produce a subclass of `Anthropic.APIError`. Without a response, `status` and `headers` are each `undefined`, hence the optional chaining.